# Three places hillclimb data can live: memory, `state.json`, `report.html`

Hillclimb eval reporting, part of the Claude API skill's eval tooling, moves data through two components under state schema v2. An adapter reads a run directory in whatever layout it has, a renderer produces `report.html`, and `state.json` is the only handoff between them. A few top-level fields don't appear everywhere, so this reference sorts them by location.

| Item | Where it exists | Where it never appears |
|---|---|---|
| `warnings`, `errors`, `trace_stats` | In memory, returned by `load()` | `state.json` and `report.html` |
| `strtab` | The data embedded in `report.html` | `state.json` |

**Diagnostics.** `warnings` and `errors` are arrays of strings, and `trace_stats` is an array of objects. The adapter's `load()` hands them to `build-report.mjs`, which prints them to stderr under `--check` only. All three are removed before either output file is written, since they can contain absolute paths and filesystem error text.

**The string table.** `strtab` maps keys to strings. When a string of 1 KB or more recurs across transcripts, the embed keeps one copy in the table and puts a reference of the form `"\u0001S:<key>"` wherever the string occurred. The script `hc-adapt.js` swaps the references for the stored text when the report loads.

**Clipped tool payloads.** The embed makes one further change. A tool payload over 24 KB is cut short, and a pointer to the trace file accompanies it. The two thresholds differ in their boundary: deduplication starts at 1 KB inclusive and needs repetition, while clipping applies above 24 KB.